**Q: I'm new to Claude Code plugins. How do I remove one from the command line? It was installed for our project.**

Use `claude plugin uninstall <plugin> [options]` in your shell; `remove` and `rm` work as aliases for `uninstall`. The command removes the plugin from one scope, meaning one of the `user`, `project` or `local` settings files. You pick it with `-s` or `--scope`, and the default is `user`, so a project install needs the flag:

```bash
claude plugin uninstall formatter@my-marketplace --scope project
```

On success Claude Code prints `Successfully uninstalled plugin: formatter (scope: project)`. In a terminal the word `Successfully` is left out of success lines; it stays when stdout or stderr isn't a terminal.